There are two ways to connect an OpenTelemetry tracer provider, which produces the spans of a trace, to Claude API calls made with the Anthropic Go SDK. One leaves client construction plain and registers the provider with OpenTelemetry itself, ahead of the first call to be traced. The other attaches the provider to a single client at the moment that client is built. Registration uses `otel.SetTracerProvider`, and the per-client route uses `option.WithTracerProvider`:

```go
// Register it, then build a plain client.
otel.SetTracerProvider(provider)
plain := anthropic.NewClient()

// Or hand it to one client.
direct := anthropic.NewClient(option.WithTracerProvider(provider))
```